**The session runs my lead agent and I hand the GitHub vault to that session. Doesn't that give the lead GitHub access too?**

A credential alone doesn't grant access. Take this Python call in Claude Managed Agents (beta), where only a researcher subagent declares the GitHub MCP server:

```python
session = client.beta.sessions.create(
    agent=lead_agent.id,
    environment_id=environment.id,
    vault_ids=[vault.id],
)
```

The `vault_ids` are session-scoped and apply to every thread, which is how the GitHub credential reaches the researcher's thread. MCP servers, however, are agent-scoped, and the lead's definition doesn't declare the GitHub server. The result is that the researcher can authenticate to GitHub over MCP while the lead agent has no access to that server.